Teams that build, review or operate a StoreConnect storefront, or that work on its point of sale (POS), can find a plugin made for those tasks in the Claude marketplace. Its contents include skills, described as portable, and specialist agents. The plugin is called StoreConnect Agent Skills, and its marketplace page is claude.com/marketplace/plugins/storeconnect-agent-skills.